**Q: I've logged in with SSH certificates for years. `CertificateFile` is in my SSH config, yet Claude Desktop on Windows seems to skip it. Did I misconfigure something?**

Your config may be fine. On Windows, Claude Desktop can connect with its own built-in SSH client instead of Microsoft's OpenSSH client, and the built-in one ignores some SSH config settings. `CertificateFile` is one of them, which is why SSH certificates can work in a terminal and still fail in Desktop.

Switch Desktop over to Microsoft's OpenSSH client. Replace a Microsoft Store install with one from the download buttons on the Desktop page, confirm that `ssh -V` in PowerShell shows `OpenSSH_for_Windows_` and 9.4 or later, install or update the client if it doesn't, then quit and reopen Desktop.